**Q: A colleague told me the Frontify plugin for Claude is pitched on governance as well as speed. Does its marketplace page really say that?**

A: Yes. The Frontify listing in the Claude marketplace describes the plugin as "a faster, more governed way to create and manage your brand content." That wording is the listing's own description of the plugin. It closes a paragraph that names the plugin's capabilities: plain-language search of brand guidelines, assets and templates, generating on-brand creative from approved templates, uploading files and sorting them into folders or collections, applying metadata, and routing assets straight through review workflows.